**Q: Total beginner question: I keep copying customer numbers off the User profiles page in the Claude Console by hand. Is there a programmatic route?**

There is. The Usage and Cost Analytics API reports usage for each user profile, which is the record that your organization created to link a customer under Linked billing (part of the Claude Platform OAuth beta). Your back end can call it with an Admin API credential.

It counts requests the way the Console does: the ones billed to you and the ones billed to the customer are both included. A profile's usage figures therefore cover all of that customer's requests, whoever paid for them.